Two of Claude Code's commands were stopped during Aiko's dependency upgrade. She marked one to run immediately and the other to run later, then closed the dialog. Claude retried the first and never mentioned the second, which is still in the list.

This is how the **Recently blocked** tab of `/permissions` behaves in the terminal. The tab lists actions stopped by the classifier in auto mode, the mode that skips routine permission prompts. `r` approves a row for a retry, `Enter` approves it for later, and `Esc` applies the approvals. When the two keys are mixed in one visit, the row approved with `Enter` stays on the tab, and Claude isn't told about that action.

Aiko has two options. She can open `/permissions` again and approve the remaining row on that visit, or, when she has two rows to approve, press `r` on both.